**Interruption text in a final progress update**

A progress update (Claude API beta, supported models such as Claude Sonnet 5.5) can close a response that stopped early after a tool call or result, standing in for unfinished work. Its text depends on thinking `display`:

| `display` | Text |
|---|---|
| `"updates"` | `This part of the response was interrupted before it finished.` |
| `"summarized"` | The same sentence, exactly |
| `"titles"` | That sentence plus a newline |
| `"omitted"` | Empty |

With Resumable Messages on, the block is absent.